**Project document content is always reported as plain text**

Code that processes project document metadata from the Claude API compliance endpoint `GET /v1/compliance/apps/projects/documents/{document_id}/metadata` has no need to branch on several content types. Every response labels the document content as `text/plain`, and no other MIME type is returned. The field that carries this constant value in the Get project document metadata response is `mime_type`.